Small captures for simple menus, large ones for the crowded room grid: that was the plan of a developer whose agent has Claude (`claude-opus-5-6`) assign housekeeping shifts in a hotel's desktop program. A square crop was under discussion too.

A driver for the computer toolset (`BetaAbstractComputerToolset20260801`, in beta in the Python and TypeScript SDKs) should do neither. Every point Claude sends is a pixel position in the full screenshots that the driver returns, and the driver converts those points to display pixels. So choose one size for full screenshots, keep it the same for the whole session, and give it the display's aspect ratio. For the hotel's 2560x1440 monitor, 1280x720 fits:

```typescript
const SCREENSHOT_SIZE = { width: 1280, height: 720 }; // the size of every full screenshot
const DISPLAY_SIZE = { width: 2560, height: 1440 };
```

The SDK never resizes images, so the driver produces that size itself, within the model's image limits.